Three .NET projects at a bicycle-rental company call Claude: a kiosk helper, a damage-report sorter and a newsletter drafter. Their maintainer has been asked which of them already use Claude API version `2026-10-21`, and her first idea is to capture each one's network traffic.

The project files answer faster. An API version is the revision of the Claude API that a request uses, and in the Anthropic C# SDK it follows from the SDK's major version. Use of `2026-10-21` began with release 13.0.0 of the `Anthropic` NuGet package. A project that references a release below 13.0.0 is therefore not on `2026-10-21`, while one on 13.0.0 or another 13.x release is. For any project still behind, the step is a major upgrade, and Anthropic's guide "Migrating to API version 2026-10-21" explains how to carry it out.